`POST /v1/organizations/plugins/{plugin_id}/versions` accepts, unchanged, a zip that was downloaded earlier from the Claude Enterprise Plugins API, because archives are served exactly as stored. This holds for an organization-owned plugin in a `manual` marketplace, and only if the archive meets the current upload requirements. The upload needs the `write:plugins` scope. In the Python SDK:

```python
client = anthropic.Anthropic()

plugin_id = "plugin_01Hq3vX8kZcN2mB7pR4tY9wL"
version_id = "pluginver_01Km7tL4pR9xF5sU2zV3jP6q"

with open(f"{plugin_id}_{version_id}.zip", "rb") as archive:
    version = client.organization.plugins.versions.create(
        plugin_id,
        files=[archive],
    )
```